**`--dry-run` and `--yes` in an `ant apply` pipeline**

`--dry-run` and `--yes` divide the CI work for the Anthropic CLI's `ant apply`. The first belongs on pull requests; the second runs only on push to the default branch, where the merge serves as approval. Run both from the directory containing the lock file `claude-lock.json`, normally the repo root, and list the project's Managed Agents directories instead of `.`, which would sweep in look-alike files. Commit the lock file afterward.

```sh
ant apply --dry-run agents environments   # pull request
ant apply --yes agents environments       # push to default branch
```